**Q: Which external lookups does the prior auth skill make during intake?**

Subskill 1 (Intake & Assessment) of the Prior Authorization Review Skill, in Anthropic's Claude for Healthcare plugin, makes four kinds of lookup. Three go through MCP (Model Context Protocol) connectors, and one uses WebFetch:

- Provider credentials are validated via the NPI MCP Connector.
- ICD-10 codes are validated in batch via the ICD-10 MCP Connector.
- CPT/HCPCS codes are validated via WebFetch to the CMS Fee Schedule.
- Coverage policies are searched via the CMS Coverage MCP Connector.

The policies found this way are Medicare LCDs/NCDs. For a commercial or Medicare Advantage plan, payer-specific policies may differ and are not applied.